The maintainer of a PHP newsletter tool has a call to Claude working and now wants the generated subject line on screen. She tried treating the response's content as a plain string and couldn't get at the words.

In the Anthropic PHP SDK, `$message->content` holds content blocks, so the text has to be taken from the block that carries it. Given a `$message` returned by `$client->messages->create(...)`, she searches for an instance of `\Anthropic\Messages\TextBlock`:

```php
$textBlock = array_find($message->content, static fn ($block): bool => $block instanceof \Anthropic\Messages\TextBlock);
echo $textBlock?->text;
```

The first line picks the block by its type, which means the code makes no guess about its position in the array. The second line reads the block's `text` property through PHP's null-safe operator `?->`, so the property access is skipped when the search finds no text block.